A bike-share operator's internal assistant gets two kinds of question: "what does the maintenance manual say about brake pads?" and "which docks ran empty most often last month?" Today both the full manual and the trip spreadsheet are pasted into every Claude API request.

The two kinds of bulk call for different fixes. For the long document, a tool that returns just the page or fields the task needs keeps the rest of the manual out of the context. For the tabular data, code execution lets Claude query the file in a sandbox instead of reading every row.

Both approaches can cost an extra call or tokens elsewhere, and the model may spend turns fetching what it once had inline. An eval, built from staff questions, determines which to keep. Since `tools` changes, the rollout belongs between conversations.